**What is served at `/.well-known/oauth-protected-resource/mcp`**

A client that gets a `401` from a Model Context Protocol (MCP) server next needs to learn which authorization server issues tokens and which scopes are supported. A server running at `http://localhost:3000/mcp` on the MCP Python SDK answers that at `/.well-known/oauth-protected-resource/mcp`. The SDK handles the path and derives the content from the `AuthSettings` passed to `MCPServer` as `auth`. The document it returns is called Protected Resource Metadata, abbreviated PRM.